All outbound traffic at a landscaping-design company passes through a proxy, including the model calls that its garden-layout agent makes to a Foundry resource. The developer has already entered the resource name and now needs the calls to go to the proxy's address.

With the `foundry` provider on a self-hosted Claude Managed Agents server, `inference.foundry.resource` (`CMA_INFERENCE__FOUNDRY__RESOURCE`) holds the resource name, and calls go by default to `https://<resource>.services.ai.azure.com/anthropic`. To reach the resource at another address, use `inference.foundry.base_url` (`CMA_INFERENCE__FOUNDRY__BASE_URL`) with a URL that ends in `/anthropic`. Set one or the other, not both, so the developer removes the resource name when adding the URL:

```yaml
inference:
  provider: foundry
  foundry:
    base_url: https://<proxy-host>/anthropic
```